**The `rep.googleapis.com` hosts for Claude**

`aiplatform.us.rep.googleapis.com` and `aiplatform.eu.rep.googleapis.com` are the multi-region hosts of Claude Models on Google Cloud (Google managed). The first matches region value `"us"` and sends requests to any region in the United States. The second matches `"eu"` and sends them to any region in the European Union. A multi-region endpoint is meant for data residency within a broad geography, with higher availability than a single region provides.